`modernize-status`, in the Code Modernization plugin, finishes with a verdict of three lines. "Where you are" names the furthest completed stage and how much it covers, for example "mapped 100%, 2 of 14 modules transformed, 1 proven". "What is stale" lists outdated artifacts, or says "nothing". "Next command" gives the single most useful next step as an exact command line to paste, accompanied by a one-line reason.